**I've used Cloudinary for years. Does the transformations skill in its Claude plugin go beyond resizing, say to video and generative effects?**

Yes. The transformations skill in the Cloudinary plugin for Claude builds and validates Cloudinary delivery URLs from natural language, and its supported operations include resize and crop modes, format and quality optimization, and effects such as background removal and generative fill. For video it supports trimming, and it also handles overlays. The plugin's listing ends that enumeration with "and more", so the named operations are examples rather than the complete set.